# Decision guide: who owns updates for Claude Desktop for Windows?

Two systems can update a managed installation of Claude Desktop on Windows: the app's built-in updater and your mobile device management (MDM) tool. Left at its defaults, the app looks for a new version roughly every four hours and applies it automatically, regardless of which version the MDM has assigned. Settle on one owner before you deploy.

**Choose the MDM if you want new versions to arrive on your schedule.**
- Set the `disableAutoUpdates` policy to 1.
- Push each new MSIX build through the MDM when you are ready.

**Choose Claude Desktop if you want the app to keep itself current.**
- Leave `disableAutoUpdates` unset.
- Deploy the MSIX a single time, using an `Add-AppxProvisionedPackage` install wrapped as a Win32 app.
- Add a custom detection script that reads the output of `Get-AppxPackage -Name Claude` and accepts any version greater than or equal to the one you provisioned.

The "greater than or equal" comparison is the important part of the second option. It keeps the MDM reporting Installed after the app has updated itself to a newer version.

| | MDM owns versions | Claude Desktop owns versions |
|---|---|---|
| `disableAutoUpdates` | 1 | unset |
| MSIX pushes | each build you adopt | once |

**What happens without a decision?** The sign of a conflict is the error "The parameter is incorrect" after an MDM deployment. It usually means that the in-app updater and the MDM have each registered the package, which leaves duplicate entries under the Claude package family. The remedy is the same choice described above: give updates to a single owner.